**Claude Desktop told me "Couldn't attach" and "files from this location are limited to 400MB." So 400 MB is the cap for every attachment on Claude for Government?**

No, this message is tied to where the file is stored. In Claude Desktop connected to Claude for Government, it appears when a file is larger than 400 MB and sits either in OneDrive or on a drive other than the computer's main one. To get past it, copy the file into a folder on the main drive that OneDrive doesn't sync. Downloads is one example of such a folder. Then attach the file from its new location.